**Compaction is lossy**

Compaction, the Claude API's beta `compact_20260112` context edit, keeps the substance of a conversation in summarized form but gives up verbatim detail. A probe in the Claude Cookbook (March 20, 2026) checked one compaction summary for six details. All 3 high-level facts central to the task were present, such as the approximate median lifespan of C. elegans at 20°C. None of the 3 obscure specifics were present; these were values from appendix table cells in files the agent had read, such as an I-squared heterogeneity value in Table A5.